**Q: One webhook URL, many Zoom customers. How do I tell whose event it is?**

Read `payload.account_id`, but only after checking the signature. In the multi-tenant webhook pattern from the Marketplace Publishing & ISV Guide, part of the partner-built Zoom plugin for Claude in `anthropics/knowledge-work-plugins`, the handler verifies the webhook signature first and returns HTTP 401 with "Invalid signature" if verification fails:

```javascript
app.post('/webhook', async (req, res) => {
  // Verify signature first
  if (!verifyWebhookSignature(req)) {
    return res.status(401).send('Invalid signature');
  }
  
  const { event, payload } = req.body;
  const accountId = payload.account_id;
  // ...
});
```

Once the request passes, the handler takes the `event` and `payload` fields from the request body. The account ID inside the payload identifies the customer, and the handler uses it to route the event.